When an application's server needs to reach the tools provided by a Model Context Protocol (MCP) server, it goes through a bridging component. That component carries communication between the application's server and the MCP server, and every tool the MCP server makes available is accessed through it. In MCP terminology, this bridge and access point is called the MCP client.